**We wrote our CLAUDE.md once, like a spec, and haven't touched it since. Is it meant to be maintained?**

It is. Treat `CLAUDE.md`, the file Claude Code reads at the start of each session, as a living onboarding doc rather than a spec. There are four good moments to update it:

- **After `/init`,** the command that drafts the file: review once and clean up the draft.
- **When Claude gets something wrong twice:** a rule is missing, so add one line for it.
- **When conventions change,** for example a new framework, test runner or set of lint rules.
- **Every quarter:** skim it and delete anything stale, since outdated instructions are worse than none.